Cloud platforms that provide access to Claude come with their own authentication steps, and those are the ones to follow when you use Claude through such a platform. The procedure of signing in to the Claude Console, clicking **Create key** and storing the resulting Developer API key (a secret that lets code call Claude) is for the Claude API.